# How to add auto-connect support to a Claude connector

Auto-connect is Claude's name for Enterprise Managed Auth, the feature that connects an organization's users to your MCP server with no individual OAuth consent. It is available on Claude Team and Enterprise plans.

## Check the prerequisites first

- **Your server uses authentication.** Enterprise Managed Auth doesn't apply to authless servers. It does work with lazy authentication.
- **Your MCP server implements MCP authorization.** This includes Protected Resource Metadata discovery. The server also has to meet Claude's authentication requirements.
- **Claude is registered in a supported way.** Your authorization server registers Claude through a Client ID Metadata Document or through a client that Anthropic set up for your server's URL. Dynamic Client Registration (DCR) isn't supported.

## Build support in five steps

1. At your authorization server, accept and validate identity assertions. An identity assertion is the signed JSON Web Token (JWT) that Claude exchanges for an access token.
2. Give customer administrators a way to register a trusted issuer, meaning a party whose assertions their workspace in your product accepts.
3. Add express admin setup. This step is recommended.
4. Test the implementation.
5. Declare support on your connector directory listing.

## What appears in the directory

Listings that are marked as supporting the feature show the **Auto-connect** label in the connector directory. Anthropic gives that mark only to Verified listings.